**Q: First time using Promptfoo here. Once the claude-cookbooks RAG evaluation finishes, how do I actually look at the results?**

You have a few options. When an evaluation in Anthropic's Retrieval Augmented Generation (RAG) cookbook is complete, the terminal prints the results for each row in the dataset. To browse the outputs in the Promptfoo UI viewer, run:

```
npx promptfoo@latest view
```

Promptfoo can also write results to an output file, and it supports many formats for that file. The cookbook's own commands use the `--output` option to save JSON, for example `../data/retrieval_results.json` for the retrieval evaluation.